**I've maintained intent-based bots for years, listing every phrasing a customer might type. We're now picking an LLM for support chat. What's the case for Claude specifically?**

Two considerations in Anthropic's customer support guidance for Claude Platform apply to you. One is conversation quality: if natural, nuanced dialogue is a priority, the guidance credits Claude's language understanding with context-aware conversations that feel more human-like than chats with other LLMs (large language models).

The other addresses your maintenance burden. When complex, open-ended queries arrive often, Claude can take on a wide range of topics and inquiries without producing scripted responses. It also doesn't need extensive programming of all the permutations of what users might say.